**Q: How do I set a separate effort level for subagents?**

Use `CLAUDE_CODE_SUBAGENT_EFFORT`, which Claude Code 2.1.316 added on October 31, 2026. It sets the effort level that subagents run at instead of having them inherit the session's effort level. It is a fallback: it applies when nothing else names an effort level for the subagent. A related change came in 2.1.317 (November 3, 2026), when subagents and teammates on a different model from the main conversation began to use that model's saved effort level or its default rather than the session's. Keep both releases in mind when working out why a subagent ran at a given level.